Commentary on finished games is the newest feature of a chess-club website. The PHP developer already has a stream from Claude open and wants one whole reply object at the end, but is unsure what to call and when.

`MessageAccumulator` in the Anthropic PHP SDK assembles that message through three instance methods, used in order. `accumulate($event)` is called for each event inside the `foreach` over the stream. `isComplete()` follows the loop and detects a stream that ended early. `message()` comes last and returns the assembled message.

```php
use Anthropic\Lib\Streaming\MessageAccumulator;

$accumulator = MessageAccumulator::forMessages();
foreach ($stream as $event) {
    $accumulator->accumulate($event);
}
if (!$accumulator->isComplete()) {
    throw new RuntimeException('The stream ended early');
}
$message = $accumulator->message();
```

`forMessages()` fits a stream from `$client->messages`; a stream from `$client->beta->messages` starts with `forBetaMessages()`.